For EU announcements on the Digital Services Act (DSA), the Digital Markets Act (DMA) and AI Act implementing acts, the place to watch is the European Commission Press Corner, which delivers press releases, speeches and Q&As by RSS or email and splits them into topic sub-feeds. For data protection guidelines, opinions, enforcement summaries and binding decisions, the European Data Protection Board publishes two RSS feeds through `https://www.edpb.europa.eu/news/news_en`. Neither requires authentication, according to the May 2026 Regulatory Source Catalog behind the reg-feed-watcher skill in Anthropic's regulatory-legal plugin (claude-for-legal).